Scripts written under programmatic tool calling (PTC), the Claude API feature where Claude's code invokes tools as functions, handle tool results with normal control flow. They can loop over results, filter them and branch on their values. Since that processing happens in code, a large intermediate result can be reduced before anything reaches Claude's context window.